After a refactor of a weather-briefing app for pilots, one code path may have lost the setting that sends Claude requests to the US. Reading through every call site is slow, so the developer looks for evidence in the usage figures.

The legacy usage endpoint `/v1/organizations/usage_report/messages` tracks data residency controls through the `inference_geo` dimension, which helps verify geographic routing across an organization. Add either pair of parameters to the query:

```text
group_by[]=inference_geo&group_by[]=model
inference_geos[]=us&group_by[]=model
```

The first splits usage by geo and model. The second keeps only `us` usage, per model. Valid values for `inference_geos[]` are `global`, `us` and `not_available`; the last is what models released before February 2026 (prior to Claude Opus 4.6 and Claude Sonnet 4.6) report. This Usage and Cost API endpoint serves Claude Console organizations with Admin API credentials, and new integrations should use the beta Usage and Cost Analytics API.